**Create Bundle Credential: secret handling and retries**

Create Bundle Credential, which adds a credential to a Claude Tag Bundle in Anthropic's beta Organization API, does not try the secret against the service it is meant for. No response returns the secret afterward.

```
POST /v1/organizations/claude_tag/bundles/{bundle_id}/credentials
```

The request can be sent again after a timeout or a 5xx error. If the credential was already stored, the repeated request returns 409.